**`allowManagedHooksOnly`**

`allowManagedHooksOnly` is one of the plugin policy keys for Claude Code, delivered through managed settings, the policy file or server-delivered policy that machines in an organization read. It restricts which hooks run. Plugins can contain hooks, and this setting doesn't trust the hooks of plugins that users enable themselves.